**Overheard at a pairing session: a one-time import script and Claude Fable 5**

**Dana:** I asked Claude Fable 5 at `xhigh` effort for a script to load one CSV file. It works, but I got a helper module, a feature flag and null checks on values that our own code always sets.

**Marcos:** Higher effort cuts both ways on that model. It often gives excellent verification, sophisticated reasoning and the most rigorous output. On routine work it can also gather more context and deliberate more than needed, and tidy or refactor things that you never mentioned.

**Dana:** It was slow, too.

**Marcos:** A task that completes but takes longer than necessary is one signal to reduce effort. Wanting a quicker, more interactive style is the other.

**Dana:** What if I keep the effort high?

**Marcos:** Then limit the scope in the prompt:

```text
Don't add features, refactor, or introduce abstractions beyond what the task requires. A bug fix doesn't need surrounding cleanup and a one-shot operation usually doesn't need a helper. Don't design for hypothetical future requirements: do the simplest thing that works well. Avoid premature abstraction and half-finished implementations.
```

**Dana:** That covers the helper. What about the checks?

**Marcos:** Continue the same prompt. Tell it to trust internal code and framework guarantees, and to skip error handling, fallbacks and validation for scenarios that cannot happen. Validation stays at system boundaries, meaning user input and external APIs.

**Dana:** And the flag?

**Marcos:** Add that it should not use feature flags or backwards-compatibility shims when it can just change the code.